`option.WithHTTPClient()` replaces the default HTTP client of the Anthropic Go SDK, and it's needed in order to wait more than 10 minutes for response headers from the Claude API. The default client stops waiting for headers at 10 minutes even when `option.WithRequestTimeout()` sets a longer timeout. Pass your own client, such as `&http.Client{}`, together with the timeout. The 30 minutes below is an example value:

```go
client := anthropic.NewClient(
	option.WithRequestTimeout(30*time.Minute),
	option.WithHTTPClient(&http.Client{}),
)
```